Retry on 404 and stop expecting work on 410: those are the two status codes a sandbox pod's fetch container has to tell apart when asking for its CMA work item. The first signals that no item has been assigned so far, and the second that the pod's item has been closed with no successor coming. A successful answer holds `session_id`, `work_id`, `secret`, `base_url` and `environment_id`, with the queue's secret payload passed unchanged in `secret`. The route is `GET /work-item`, served by `cma-dispatcher` from anthropics/anthropic-cli.